**List Project Tag Keys as the first call of a run**

List Project Tag Keys should be the opening request of any run of code that uses the Claude Admin API's project tag endpoints, which are in beta:

```
GET https://api.anthropic.com/v1/organizations/apps/project_tag_keys
```

If this call returns a `404` error, the code should stop the run there. The check belongs at the start of every run.